# HTTP 404 after detaching a Claude Tag Bundle twice

An HTTP 404 is the expected answer when code tries to detach a Claude Tag Bundle from a Slack channel or workspace a second time. Suppose a script sends `DELETE /v1/organizations/claude_tag/bundles/{bundle_id}/targets/{target_id}`, the detach succeeds, and the script then sends the identical request again: the second response is 404 rather than 200. That is how the Claude API's beta Detach Bundle endpoint handles an already detached Bundle Target.